Comparing the code that a team ships with Claude Code against the code that it ships without it shows where the tool is making a difference to engineering velocity. Team and Enterprise organizations can get this comparison by linking their GitHub account, provided that they are on GitHub Cloud and have not enabled zero data retention (ZDR) for Claude Code. The comparison is not offered to Claude Console users. The feature is named contribution metrics and is in public beta.